**Q: My subagent loop treats anything other than `tool_use` as finished. Is that how the Claude API orchestration-mode example does it?**

It adds a check first. In that example, which fans work out to parallel subagents, the Python loop appends the assistant content and then branches on `stop_reason`. A `pause_turn` triggers another request, and `tool_use` falls through to running the tools. Every other reason ends the subagent with its text blocks joined, plus a warning if the output hit `max_tokens`:

```python
if response.stop_reason == "pause_turn":
    continue
if response.stop_reason != "tool_use":
    text = "".join(
        block.text for block in response.content if block.type == "text"
    )
    if response.stop_reason == "max_tokens":
        text += "\n\n(warning: subagent response was truncated at max_tokens)"
    return text
```

Your current rule would end the subagent on a paused turn, so add that branch ahead of it.